If no mod has loaded at the start of an interactive Claude Code session, one thing to check is whether the working directory is still untrusted. Mods, the plugins that execute code inside Claude Code, are held back in such a directory while Claude Code waits on the user. Loading can happen only after the user responds to the trust prompt.